### Compose logs: which directory, which flags?

*No Kubernetes here, only Docker Compose. How do I preserve logs from a compromised Claude Enterprise MCP tunnel?*

From the install's deployment directory, run:

```bash
(umask 077; docker compose logs --timestamps > ~/tunnel-logs.txt)
```

Next, run `docker compose ls -a`. For each other project it lists from that same directory, repeat the capture with `-p <name>` placed before `logs`, writing to a different file:

```bash
(umask 077; docker compose -p <name> logs --timestamps > ~/tunnel-logs-2.txt)
```

Saving logs should take 1 minute at most. The files can hold sensitive data, so copy them to a safe system without delaying the stack's shutdown once the tunnel is archived.